**Q: Before we upgrade to Claude Sonnet 5.6, which of our apps risk losing the model's running commentary between tool calls? Some use Sonnet 4.6, one uses Sonnet 5.5.**

All of them are at risk. That commentary is called progress updates. Claude Sonnet 5, Sonnet 4.6, Sonnet 4.5, Sonnet 4, Haiku 5.5 and Haiku 4.5 return the updates in `text` blocks. Claude Sonnet 5.6 puts any update longer than a sentence or two in a `thinking` block, and those blocks have no text by default, so your Sonnet 4.6 apps stop showing it.

If the Sonnet 5.5 app showed updates by using the `between_tools` thinking type, it loses them too. To bring the text back, set thinking `display` to `"summarized"`, or to `"updates"` with the `thinking-display-updates-2026-08-18` beta header, and render non-empty `thinking` blocks.